**Checklist for pointing an OpenAI client at Claude**

Where requests go, how they authenticate, and which model answers are the three things to change before an official OpenAI SDK talks to Claude:

1. Destination: set the base URL to `https://api.anthropic.com/v1/`.
2. Credential: use a Developer API key from the Claude Console instead of the OpenAI key.
3. Model: name a Claude model, for example `claude-opus-5-6`.

A fourth item applies only to personal or service account keys scoped to the organization: send `anthropic-workspace-id` with each request, for instance as a client default header. These steps enable the OpenAI SDK compatibility layer.